A fund administrator looks after three companies formed in Delaware: one corporation, one LLC and one LP. To save time she plans to look up one due date and apply it to all three.

The entity-compliance skill in Anthropic's corporate-legal plugin (repository anthropics/claude-for-legal) warns against exactly this. According to the skill, a filing calendar depends on entity type, not just jurisdiction, and treating a "Delaware entity" as a single bucket is a common and consequential error. Delaware corporations, LLCs and LPs have different filings, different deadlines and different consequences for a miss. The skill therefore tells Claude to confirm the entity type from the entity table before computing or reporting any deadline, and never to copy a deadline from one entity type to another in the same state. Each of her three companies gets a deadline worked out from its own type.